Picture a help bot built on Claude Managed Agents that receives question after question through the day. There is no single deliverable to grade, and defining an outcome (a rubric-graded kickoff) for every answer is not the intended design. The same holds for an agent that a person steers while it works, or one behind a chat surface. Sessions of this sort start with a conversational kickoff.